**`error.details.error_code` on Get RBAC Role**

`error.details.error_code` is the location in the response body where the Claude API's beta Get RBAC Role endpoint (`GET /v1/organizations/rbac_roles/{rbac_role_id}`) reports its specific error codes, such as `rbac_role_not_found`. Those codes are not the only possible failures, because the endpoint can also return the Claude API's general HTTP errors. Get RBAC Role retrieves an RBAC (role-based access control) Role by ID and is available to Claude Enterprise organizations only.